To test a code-review bot built on the Claude API, a team wrote a pipeline that injects bugs into clean functions and records the buggy line as the expected answer. A reviewer finds six cases where the recorded line number is off by one, corrects them by hand, and adds a filter that drops similar-looking rows.

That repair is aimed at the wrong place. When eval cases come from a pipeline, problems in the output are symptoms of something upstream. Patching individual items leaves siblings of the same bug in the set: other cases carry the same off-by-one error and nobody happened to sample them.

The rule for generated cases is to fix the generator, not the filter. The team should find where the pipeline computes line numbers, adjust that code, and regenerate the cases.